Amara, a freelance video editor, likes the invoice dashboard that Claude built for her. A minute after opening it, she notices a gap: several clients haven't paid, and nothing shows how long she has been waiting on each one. She dreads rewriting her long original request.

There is no need to start from scratch. After seeing a dashboard, she can continue the conversation with Claude and ask for improvements such as calculations, additional tabs or new features. Her follow-up prompt can be short: "Can you add a column showing how many days it's been since each invoice? I want to see which pending payments are getting old."

Claude revises the existing spreadsheet with that column. If she later wants another calculation or a separate tab, she can request it in the same way.